A natural-history museum runs an exhibit-label writer and a school-tour planner on one self-hosted Claude Managed Agents server. The operator wants an outer boundary for both, while each agent's developer wants a narrower set of sites.

Web reading is governed at two levels. Each agent has its own web search and web fetch restrictions, which work as they do on the hosted service. Above those sit optional server-wide settings that apply to every agent: `web_tools.allowed_domains`, `web_tools.blocked_domains` and `web_tools.max_content_tokens`. The operator adds them to the server's settings and applies the change; the allowed and blocked lists can't be combined.

The server enforces consistency at save time. If the tour planner's developer lists a domain that the server-wide limits don't allow, the server refuses to save that agent. Domain lists restrict reading only, and each search query still goes to the search service.